A financial analyst named Tomás builds a question-answering assistant over company reports. Its replies run longer than the short reference answers he wrote, and his homemade word-matching script fails nearly all of them.

Grading by substance fits better, and the end-to-end evaluation in the Claude Cookbook guide "Retrieval augmented generation" (July 2, 2024) shows it. A judge model, Claude 3.5 Sonnet in the recorded run, compared each Generated Answer with a reference Correct Answer. It marked an answer correct when all critical information was present and nothing was contradicted. Extra details, examples or additional metrics did not count against it.

In one case the reference listed accuracy, cost and speed. The Generated Answer covered all three and added F1-score, consistency and interpretability. The judge called these supplementary and returned `<is_correct>true</is_correct>`. Tomás can keep his references short, provided they contain the critical points.